Two untouched runs of a subtitle-correction tool's test set give different scores, and its developer worries that an automated cost search will mistake luck for progress. Two settings determine whether the answer from `/claude-api hillclimb`, the Claude API skill's search command in Claude Code, can be trusted.

First, hold out a split of tasks that the search never reads. Adoption is judged on that split, so confirmation catches a change that fits only the tasks the search saw. In Anthropic's tau2-bench retail measurements on earlier models, this is what caught the overfit prompt edits.

Second, repeat the baseline before the first change. Identical runs of one starting configuration differed by several tasks in those measurements, and the repeats give the search's adoption gate a noise bar.

The developer sets up both, then runs the command in the evaluation directory.